**Can I put a Go module from our own host in the environment's `packages` list and have the agent set `GOPRIVATE` as its first command?**

The ordering defeats that plan. In Claude Managed Agents (beta), a cloud environment's `packages` field installs packages into the sandbox before the agent uses it. Go modules listed there install before the agent can set `GOPRIVATE` or `GONOSUMDB`, the settings that stop verification against `sum.golang.org`.

Under `limited` networking, install modules from hosts outside the well-known public ones during the session. Add the host to `allowed_hosts`, then have the agent run the following before fetching:

```bash
go env -w GOPRIVATE=go.example.com
```

Go's services fully serve most modules from well-known hosts such as `golang.org`, and `packages` accepts entries like `"golang.org/x/tools/cmd/goimports@latest"` when `allow_package_managers` is `true`.